# Code review: porting a Messages API agent to the Claude Agent SDK

*The pull request moves a Python agent from the raw Messages API to the Agent SDK and prepares its tools, adapted from Anthropic's Agent SDK workshop, for production.*

**Comment 1: leftover loop.** The port still contains this line:

```python
while stop_reason == "tool_use":
```

Please remove it. The SDK supplies the agentic loop, which keeps going while the model requests tools, and our code should subscribe to the message stream. Also check whether our own retry, streaming and session-handling code is still needed, since the SDK has all three out of the box. The workshop's rough estimate is 50% fewer lines for equivalent behavior, and this diff has barely shrunk.

**Comment 2: tool schemas.** The hand-written JSON Schema blocks were needed on the raw API. Here, tools are declared with the `@tool` decorator and Python types.

**Comment 3: mock tools.** The description proposes rewriting the agent once real integrations replace the mock data. That rewrite is unnecessary. The `@tool` contract is identical in both cases, so we swap each mock implementation for a real API call and leave the agent code alone. The workshop uses fake data to keep attention on SDK patterns rather than integrations, and because real APIs flake, rate-limit and change. Those behaviors are what our tools will now be exposed to.

**Comment 4: evaluation.** The ticket says "use the SDK's eval harness", but according to the workshop the SDK doesn't have a built-in one yet. Most teams with production agents build something simple: a list of (prompt, expected_behavior) pairs, which they run and then have a model judge. Let's add that as a follow-up.